**Why a mismatch count alone is not enough**

Flagging unmatched records without either a proposed correction or a reason that none exists hands the work back to the user. Stopping that is the declared purpose of `data-consolidate`, the data-joining skill in Claude for Manufacturing. Its instructions therefore require one of two things to be shown for each mismatch class: a concrete proposal, such as asking whether to strip a `Rev 2` suffix so that records match, or a plain statement that no automatic fix is available. Nothing is applied without an explicit yes. The skill sums up this gate as "Propose the fix; never apply it silently."